A developer building a spreadsheet cleanup service wants Claude to run scripts against uploaded files and is wondering which machine those scripts will execute on. In Claude Managed Agents, which is in beta, the environment answers that question: it sets where the agent's tools and code run.

The work happens inside a sandbox, an isolated workspace such as a container, where the agent runs commands and works on files. Two options exist. The default is a cloud environment, in which Anthropic runs the sandbox. The alternative is a self-hosted sandbox, which the developer runs on their own infrastructure. For the spreadsheet service, the deciding question is whether the scripts must run on machines the developer controls. If they don't have to, the default cloud environment fits.